Every 15 to 60 minutes is the refresh interval to expect from a frequently viewed Home Screen widget that Claude built, and some times of day, such as nighttime, can stretch the wait. The timing is up to iOS, which chooses when fresh data loads. This schedule describes custom widgets in Claude for iOS, a beta feature for iPhone and iPad users on Pro, Max, and Ultra plans.